Tomasz builds websites for a furniture retailer and has been asked to put Zoom Virtual Agent on the help page. He needs to know how many settings the embed takes and which one carries the key for the script he is adding.

The environment-variables reference in the virtual-agent skill of the partner-built Zoom plugin for Claude lists these settings in a group called Web Embed Runtime. The group has four variables:

```
ZVA_API_KEY
ZVA_ENV
ZVA_CAMPAIGN_ID
ZVA_ENTRY_ID
```

The key goes in `ZVA_API_KEY`, which holds the Virtual Agent API key for the campaign SDK script. Of the remaining three, `ZVA_ENV` names the deployment region, while `ZVA_CAMPAIGN_ID` and `ZVA_ENTRY_ID` are both marked optional. Tomasz stores the API key under `ZVA_API_KEY` and decides separately whether he needs either optional value.